"Property ordering" and "Schema compilation" are headings in the Claude API's structured outputs schema rules. The order of properties given under the first, and the content of the second, describe only models later than Claude 5.5. The exception is the 429 error, which applies to all models. On Claude Mythos Preview and models versioned 5.5 or lower, such as Claude Haiku 5.5, Claude writes properties in the order that the schema lists them, whether they are required or optional.